**I'm new to this. I attached an Excel sheet in Chat in Claude Desktop (my agency uses Claude for Government) and Claude couldn't open it. Is something wrong with my spreadsheet?**

The likely causes are in the app, your settings, or the device. When Claude in Chat can't open an attached Word, Excel, or PowerPoint file, or can't work with a very large PDF, there are three usual explanations. Claude Desktop may be out of date. The **Advanced file analysis in Chat** setting may not be in effect for your user account. Or Claude Desktop may be unable to start Claude's workspace on your device. Start by updating the app, then ask a tenant administrator or organization owner to check your settings.